Noor's setup script pushes three settings into a Claude Code plugin. After she mistypes one key, the step fails, and she wonders whether the two correct settings were saved, leaving the plugin partly updated.

They weren't. The command she uses, available in Claude Code v2.1.285 or later, is all or nothing:

```bash
claude plugin configure formatter@my-marketplace --values-stdin < values.json
```

Claude Code validates every value against the type that the option declares. If a key isn't declared in the plugin's manifest, or a value fails validation, the command saves nothing, prints `Failed to save configuration:` followed by the reason, and exits `1`. Noor's script can stop on that exit code.

Once she corrects the key and reruns the step, the command prints `Configuration saved. Restart Claude Code to apply it.` She then restarts Claude Code so that the new values apply.